A data engineer is designing table columns for Slack messages, bot posts and wake-ups that reached Claude remote sessions. In the Compliance API's Retrieve remote session messages response, these arrive as entries whose `delivery` object has `type` `poll_event`, with five fields: `type`, `authority`, `event_kind`, `sender` and `sent_at`.

```json
{
  "type": "poll_event",
  "authority": "human_other",
  "event_kind": "slack_message",
  "sender": { "type": "slack_user", "user_id": "user_id" },
  "sent_at": "2019-12-27T18:11:19.117Z"
}
```

`event_kind` is a string or null naming the kind of event, such as `slack_message`. `authority` is `human_other`, `human_principal`, `peer_agent`, `world_event` or null. It records how the session treats the event, as the server classed it, and does not say who sent it: a Claude session's Slack post is `world_event`. His schema should therefore store `authority` and `sender` separately and allow nulls.